Line comments in the Files pane came to the Code tab of Claude Desktop in v2.19675.0 (2026-10-01). They let a user attach a remark to lines of a file that is open in the pane. There are two ways to create one: click the + beside a line, or select text and choose Add comment. The comment is sent together with the user's next message.